**A removal that succeeds although Claude was never turned off**

An administrator may see a Slack channel removed from Claude Tag while Claude was still on there, although such requests are usually refused as a safeguard for active channels. This outcome is expected when the organization can't change the channel's `enabled` setting at all and only has to look up the `slch_` ID before deleting. The condition behind it is a restricted compliance configuration, such as zero data retention. The behavior belongs to the Claude Tag API, a beta offered solely to Claude Enterprise organizations.